Tomás owns a small bicycle shop and wants to change how the chat widget on his website looks. The widget runs on Voiceflow, but he is new to the product and can't tell whether his question counts as building, customizing or deploying.

The general skill in the Voiceflow plugin for Claude, named `voiceflow`, suits this kind of starting point. It is for answering Voiceflow product and how-to questions. It is also for building, customizing, deploying, inspecting and debugging agents and website widgets, so his widget question is in scope.

According to the plugin's listing on claude.com, the `voiceflow` skill "routes tasks to focused skills and cites current documentation for facts." Tomás can ask Claude his how-to question in ordinary words, and by that description the skill handles the routing and supports factual answers with citations to current documentation.